People who have the classic side panel in Claude in Chrome (paid plans, Chrome browser) can make a saved workflow start by itself at a set time, with Claude notifying them once it finishes or if it requires input. The settings to pick are the model, the date and time, and how often it repeats. They become available by turning on Schedule while creating or editing the shortcut, which is the classic panel's name for a saved workflow.